`launch-review`, the launch review skill in the product-legal plugin of Anthropic's claude-for-legal repository, states that it does not replace a conversation with the product manager (PM). Claude works from the PRD, the product requirements document, and the skill warns that this document is often wrong or out of date. Its stated division of labor is that "the review surfaces questions, a human asks them."